Events from spring 2026 lie within the period that current Claude models know most extensively and reliably. That period, whose end is called the reliable knowledge cutoff, runs through October 2026 for Claude Sonnet 5.6 and Claude Opus 5.6, and through June 2026 for Claude Haiku 5.5 and Claude Fable 5.2. One legacy model stops earlier than all four, at January 2026, which is also when its training data ends. That model is Claude Opus 4.8.